**Getting Claude Code acquainted with a codebase**

Before asking Claude Code to work on a project that is new to it, have it study the code and record what it learns. Claude Code can look through the codebase, noting how the project is structured, what it depends on, which commands it uses and which coding patterns it follows. The summary of that scan goes into a `CLAUDE.md` file. The command that triggers this first step is:

```
/init
```